A `modelOverrides` entry isn't required for every model in Claude Code. On Amazon Bedrock, Google Cloud's Agent Platform, and Mantle, an Anthropic model ID without an entry resolves to a provider-specific ID as long as the provider supports that model version. Mantle is the case to watch, since it supports only a subset of versions. For an Anthropic model ID outside that subset, Claude Code sends the raw ID to Mantle without mapping it, unless `modelOverrides` has an entry that covers the ID.